Capital letters or a plus suffix in an address won't spoil a member lookup in a Claude Enterprise organization. The Admin API ignores letter case when matching and accepts common variants of the same address, so a search for `jane+hiring@example.com` finds the member stored as `jane@example.com`. This behavior belongs to the `email` filter of the member list, `GET /v1/organizations/users`, shown here in the Anthropic Python SDK:

```python
import anthropic

client = anthropic.Anthropic()

for user in client.organization.users.list(email="jane+hiring@example.com"):
    print(user.id)
```